**Q: Wasn't Grant Guardian just an internal tool that the McGovern Foundation bought from an outside vendor for its own staff?**

No, on both counts. The Patrick J. McGovern Foundation (PJMF) built Grant Guardian itself, using Claude, and it intended the tool as a solution for the whole philanthropic sector. Anthropic's case study notes that PJMF is one of only a few private foundations with an in-house team of engineers and data scientists. The motive did come from its own experience: PJMF faced the problems of financial due diligence, the review of nonprofit finances before a grant is awarded, firsthand in its grant making. It concluded that the process wasted time for funders and nonprofits alike and decided to build for the sector.